The organization's limits on Claude Platform are enforced at all times, independently of the custom spend and rate limits given to its workspaces. The limits of the individual workspaces may total more than the organization's limits. That larger total adds no capacity, because the organization-wide limits still apply on top of each workspace's own settings.